**Q: `blockReadsOutsideWorkingDirectories` is configured, yet Claude Code stopped prompting me about shell commands that might read outside my folders. Bug?**

If you are in Auto mode on Anthropic's API, it is intended. Claude Desktop v19.39161.1 (2026-12-17) changed the managed setting `blockReadsOutsideWorkingDirectories` for that combination: Claude Code stopped asking about shell commands that may read outside the session's folders, and Auto mode's safety check became what decides on them. The commands still get a decision, but it comes from the safety check instead of a question to you. The release tied the change to two conditions, Auto mode and Anthropic's API, so confirm that both describe your session.